Two recruiters and a hiring manager at a staffing agency want Claude to have a shared access package in their Slack group message. Slack refuses the manual attempt, so the developer looks for a way to do it in code and finds none.

Neither route works while the lock is on. Claude Tag read-only mode refuses attaching an ordinary Bundle (a set of instructions, repositories, plugins, credentials, and domains) to a group direct message, and the Claude Tag API doesn't offer that change whether the mode is on or off. An organization owner must turn read-only mode off first, and then the change can be made by hand.

Other examples that need the same step are a refused setting change on the Slack defaults and disconnecting a workspace or Enterprise Grid. The Claude Tag API is in beta and available to Claude Enterprise organizations only.